Given a list of prompts to send through batch processing, wrap each one in an object with two keys. `custom_id` identifies the request, and `params` holds the same request parameters that the standard Messages API uses. The Anthropic Python SDK submits the whole array as a Message Batch when it is passed as `requests` to `client.messages.batches.create()`.

```python
from anthropic import Anthropic

client = Anthropic()
prompts = {"my-first-request": "Hello, world", "my-second-request": "Hi again, friend"}

client.messages.batches.create(
    requests=[
        {
            "custom_id": custom_id,
            "params": {
                "model": "claude-opus-5-6",
                "max_tokens": 1024,
                "messages": [{"role": "user", "content": text}],
            },
        }
        for custom_id, text in prompts.items()
    ]
)
```